**Missing notes after a clearing on Claude Opus 5.6**

An agent on Claude Opus 5.6 that reaches for a detail after tool results were cleared may find it was never written to memory. The memory tool does tell Claude to save progress, but on this model and on Claude Sonnet 5.6 a second prompt is absent: the warning that the Claude API otherwise sends as context approaches the clearing threshold of context editing (beta). Test the timing of saves on both models, and put a tool in `exclude_tools` if its results turn out to be needed.